Prompt-cache reuse across users and machines improves when per-user context, the auto memory location for example, sits in the first user message instead of in the system prompt. The Python Agent SDK can relocate that context for agents that use Claude Code's preset system prompt. Request it with the optional `exclude_dynamic_sections` boolean in the `SystemPromptPreset` dictionary.

```python
from claude_agent_sdk import ClaudeAgentOptions

preset = {
    "type": "preset",
    "preset": "claude_code",
    "exclude_dynamic_sections": True,
}
options = ClaudeAgentOptions(system_prompt=preset)
```